"Can our Claude data be encrypted with a key we make ourselves in Google Cloud?" The question lands on the desk of the developer behind a podcast show-notes generator, who had pictured writing an encryption layer by hand.

The feature for this is customer-managed encryption keys (CMEK) with Google Cloud KMS, Google Cloud's key management service. Setup has three parts. The developer creates a Cloud KMS key, gives Anthropic access to that key, and then puts the key to use. The last part can happen in Claude Platform, in Claude Enterprise, or in Claude Models on Google Cloud (Anthropic managed).

Claude Code can handle the setup, starting from this prompt:

```text
/claude-api help me configure a customer-managed encryption key with Google Cloud KMS
```

On Claude Platform, attaching a key to a workspace can't be undone. The key can't be removed from the workspace or replaced afterward.